**Carbone Skill: keeping syntax accurate**

The Carbone Skill, the official Carbone templating reference in the Claude plugin marketplace, is meant to guard against two errors. One is inventing Carbone syntax. The other is confusing Carbone's syntax with that of a different templating language. Its listing puts the claim this way: "The skill ensures Claude never invents or confuses Carbone syntax with other templating languages like Mustache or Handlebars." This is the listing's stated aim for the plugin.